`org:admin` is the scope that an access token must carry for every Admin API request that sets up customer-owned storage on Amazon S3, a feature of the Enterprise Frontier Safeguards (EFS) beta. The account that owns the token must also have the admin role. This token is short-lived, so a request that returns a 401 error calls for getting a new one.